A data team's assistant starts nightly warehouse exports that can take 45 minutes. When Claude ends its turn during an export, the program gives up after half an hour and the export is stopped. The developer assumed the API imposed that cutoff.

The cutoff comes from Anthropic's Python tutorial for async tools, which run slow Claude Messages API tool calls in the background. Both of its time limits are the program's own choices:

```python
MAX_WAIT_SECONDS = 600
MAX_IDLE_SECONDS = 1800
```

`MAX_WAIT_SECONDS` caps a single wait and is passed as `max_wait_seconds` in the `wait_20261101` tool entry. `MAX_IDLE_SECONDS` is how long the loop waits for a running call to finish after Claude ends its turn, and the loop ends if none finishes in that time.

Set the second limit longer than the slowest tool takes. A 45-minute export needs a value above 2700 seconds.